**Briefing: Orange's reported manga localization results with Claude**

**Company.** Orange is a small entertainment startup in Asia Pacific that delivers digital manga in English to readers worldwide. It builds on the Claude Platform, using Claude to automate complex translation tasks without losing natural dialogue or the voices of individual characters. Every figure below comes from Anthropic's customer case study of Orange.

| Measure | Result with Claude |
|---|---|
| Efficiency compared with existing processes | 5-7x improvement |
| Delivery capacity | From 5 to 50 books per month |
| Generation time per manga volume | From over 10 hours to under 2 hours |
| Adoption rate of Claude-generated translations | 50-75% |

**Reading the figures.** The measures describe different things and should be quoted separately. The 10x improvement refers to delivery capacity, since 50 books per month is ten times the earlier 5. The 5-7x range refers to efficiency relative to Orange's existing localization processes. Generation time is given per volume and as a pair of bounds: it used to exceed 10 hours, and it fell below 2 hours.

**Results without a number.** The case study also lists two qualitative outcomes. Orange successfully translates complex elements of manga, including onomatopoeia (words that imitate sounds) and specialized expressions. Its translators are also able to concentrate on the creative and nuanced aspects of localization.